# Troubleshooting Claude Code Sessions and Worktrees

## `claude --continue` prints `No conversation found to continue`

Claude Code saves every conversation locally, and `claude --continue` reopens the most recent session in the current directory. When no session exists there yet, the command prints this message and exits. Check that you are in the directory where you did the earlier work. If you have never run Claude Code there, start a new session with `claude`.

## The session you want is not the most recent one

`--continue` goes to the latest session. To select a different one, open the list:

```bash
claude --resume
```

If a session is already running, type `/resume` inside it.

## You want a worktree in a brand-new repository

A git worktree is a separate checkout on its own branch. It is created from an existing commit, so the repository needs at least one commit before you can use one. Commit first, then run:

```bash
claude --worktree feature-auth
```

## Two sessions are making edits that collide

Give each session its own worktree. Run the command above in one terminal, then run it with a different name in a second terminal to start an isolated parallel session.

## You aren't sure whether a behavior is expected

Claude can answer questions about its own features and limitations from inside Claude Code. For an answer drawn from the current documentation, tell it to check the Claude Code docs, as in:

```text
check the Claude Code docs: can Claude Code create pull requests?
```

Specific questions produce detailed answers, so name the command or feature that puzzles you.